A skill that an agent file references through a GitHub URL does not follow its branch from one `ant apply` run to the next. The Claude CLI keeps it at the commit stored in `claude-lock.json`, so new commits in that repository have no effect on ordinary runs. To resolve those URLs again and move off the pinned commit, run the command with `--upgrade`.